Two kinds of platform are distinguished in the Claude platform's User Profiles API. A reseller of raw inference registers the resold-to company as the profile and is described by the value `"passthrough"`. A seller of a product that calls the API behind the scenes registers an individual end-user of that product, and the matching value is `"application"`. These are the two values of the type `UserProfileAccessType`.